An `mcp_tool_result` block that contains an image ties the rest of the conversation to one beta header. In the MCP connector (beta), which links the Claude Messages API to remote Model Context Protocol (MCP) servers, the next turn needs the assistant message returned exactly as received and `mcp-client-2026-11-21` sent again. Switching to `mcp-client-2026-09-15`, `mcp-client-2025-11-20` or any other `mcp-client` header makes a request with such an image fail with a 400 error.